At month's end, a law firm's finance administrator loses several days producing and filing hundreds of individual documents, and he wants to know whether the whole job can run unattended. Anthropic's case study on Athena Intelligence reports such a result at an AmLaw 100 law firm. There, Claude now generates and distributes all 400 monthly compensation memos end-to-end on the Athena platform, where Sonnet 4.5 handled the bulk of autonomous workflows at the time. The earlier process took 2–3 days every month. It relied on Excel macros, individual PDFs and manual drops into secure SharePoint folders, with a two-person verification check. The job now runs overnight with zero manual intervention.